After pointing a working Python script at Claude Sonnet 5 on Amazon Bedrock, Rafael gets a 400 error on every request. The only unusual thing in the script is a block that reserves tokens for reasoning:

```python
additional_model_fields["thinking"] = {
    "type": "enabled",
    "budget_tokens": thinking_budget
}
```

That block is the manual configuration for extended thinking, the feature that lets Claude reason before answering, and it is being phased out. `thinking.type: "enabled"` with `budget_tokens` is deprecated on Claude Opus 4.6 and Claude Sonnet 4.6. Claude Opus 4.7 and later models, including Claude Opus 5 and Claude Sonnet 5, do not support it and reject such requests with a 400 error.

On these models Rafael should use adaptive thinking, where Claude decides how much to reason, with the effort parameter as guidance:

```python
additional_model_fields["thinking"] = {
    "type": "adaptive",
    "display": "summarized"
}
```